**Changing the Claude in Chrome extension's organization**

The Claude in Chrome extension switches to another claude.ai organization through a new sign-in. Log out in the extension's settings, log back in, and select the organization that Claude Code's `/status` command shows in its `Organization` row. Be aware that logging out of the extension loses the shortcuts and scheduled tasks saved in it. Try the other fixes for connection errors first, such as restarting Chrome and Claude Code and running `/chrome` to reconnect.